The eSafety Commissioner is the independent online safety regulator of the Australian Government. Its role has two parts: helping to safeguard Australians who are at risk of online harms, and promoting safer, more positive online experiences. Anthropic describes this regulator in the Claude Help Center article on its compliance with the Digital Industry Standard (DIS Standard) in Australia.